**Finding the domain entry fields in C#, Go and Rust**

A developer who works with a Bundle's domain entries through an SDK for the Claude Tag API (beta, Claude Enterprise organizations only) may see field names that differ from those in error messages. Domain entries allow or block hosts. In C# and Go, the names are capitalized, so the code uses `Match` and `Action`. Rust has its own name for the first one, `request_match`. `Match` and `request_match` both correspond to the API field `match`, while `Action` corresponds to `action`.